**I'd like to know how much of my project is exposed to attackers and how to cut that down. Does Claude Code have a tool for it?**

Use the attack surface analysis in the Claude Security plugin. It examines the parts of your project that an attacker can reach, which is the attack surface, and proposes changes to make it smaller. Start Claude Code at the root of your repository, in auto mode where that mode is available, and enter:

```text
/claude-security:attack-surface-analysis
```

Expect that it may run for a long time and use a significant number of tokens. Leave Claude Code open and the repository untouched until it ends. It isn't a substitute for a scan, which is what looks for vulnerabilities.